Costs from the default workspace show no ID in the Claude API's legacy cost report, even when the report is grouped by workspace. A reader of `GET /v1/organizations/cost_report` results therefore has two possible explanations for an empty value: the request left `workspace_id` out of `group_by[]`, or the spending came from the default workspace. For costs of any other Workspace in a workspace-grouped report, the `workspace_id` field gives the ID of the Workspace that the cost belongs to.